**Reading Claude for Government analytics charts with a screen reader**

An admin who uses a screen reader in Claude for Government can hear the name of each chart on the Analytics page of the Admin Console and can go through the values it plots in table form. What makes this possible is the set of text alternatives that release 2026.08.25.2 attached to those charts.